**Finding out which GitHub step is unfinished**

You don't have to guess which part of GitHub setup is blocking a Claude Code project. Two places, the project page and the **New project** dialog, state the step that is still incomplete and provide a link to where it gets done. Once you've completed the step at that link, return and use **Check again**, which the dialog may or may not show. This applies to Projects in their public beta on the Pro, Max, Ultra, Team, and Enterprise plans.